Unsigned desktop extensions are allowed, and organization settings determine what members can install in Claude Desktop, on a computer that signs in to claude.ai and carries no extension-related setting from a device management tool. A desktop extension is a local MCP server, and those per-computer settings are known as device keys. This state lasts while all four of the keys remain unset on the computer: `isDesktopExtensionEnabled`, `isDesktopExtensionDirectoryEnabled`, `isDesktopExtensionSignatureRequired` and `developerModeEnabled`.